**Restore the old token if needed: what the step does**

**Restore the old token if needed** is a recovery step for a Claude Enterprise MCP tunnel on Docker Compose, used after the second tunnel client in a connect token switch fails. It applies when you can't correct the cause immediately. The old tunnel client reads the stored token if it restarts, so put the old token back. From the deployment directory, run the **Store the new token** command and enter the old token:

```bash
(
  sudo -v && printf 'Connect token: ' && read -rs TOKEN; echo
  [ -n "$TOKEN" ] && printf %s "$TOKEN" |
    sudo install -m 0400 -o 65532 -g 65532 /dev/stdin data/connect-token &&
    sudo ls -l data/connect-token
)
```